The Summary file in the Download menu of the Claude for Government Analytics page holds the usage totals for the selected time window. Like the page's other CSV usage exports, it follows the view and window chosen on screen. Credit figures are the exception: any that appear in the Summary file are the account's latest, whichever window is selected.